A TypeScript admin panel for a language-learning app shows the label "You are at the start" whenever a Claude Managed Agents (beta) list response has no usable backward pointer. On the vaults screen, the label appears on every page, including the fifth.

The check merges two different cases of the `prev_page` response field, the cursor for the previous page. A value of `null` means the first page of an endpoint that supports backward pagination, which is currently only `GET /v1/sessions`. On endpoints without backward pagination, the field is absent from the response, and that absence says nothing about position.

With `body` as the parsed JSON response:

```ts
if (!("prev_page" in body)) {
  // endpoint cannot page backward
} else if (body.prev_page === null) {
  // first page
} else {
  // send body.prev_page as the page parameter
}
```

The label belongs only in the `null` branch.